The content-creation skill in Anthropic's marketing plugin says where a call to action (CTA) should go in three formats. On landing pages it sits above the fold, so that users do not have to scroll to act. In emails it comes after value has been established and not in the first sentence. In blog posts it goes at the end, once the writer has earned the reader's trust.